`configs` and `execute` are the two places to customize a driver for the beta browser toolset in Anthropic's Python and TypeScript SDKs. A driver is the class that operates the browser, and each operation it can offer Claude is a member. The `configs` constructor option enables or disables members one by one. An override of `execute` wraps member calls with your own code, before and after. These settings aren't independent: once `execute` is overridden, the SDK counts every member as implemented, and `configs` has to turn off the members that the driver can't serve.